Programmatic tool calling, in which Claude writes code that calls tools, is a generalizable pattern with three implementation approaches. Client-side direct execution runs the code locally in the application. Self-managed sandboxed execution runs it in a sandboxed container that the developer builds and maintains. Those two use the developer's own infrastructure. Anthropic-managed execution is the third approach, the managed version offered through the Claude API.